**Blocking all requests to previously allowed hosts in Claude Tag (Python)**

Suppose a Claude Tag Bundle has an allow entry, and every request to that entry's hosts should now be blocked. In Python, pass `None` for `ports`, `methods`, and `path_patterns` inside `match`, alongside a block `action`. Give the entry's `apr_` ID first without a keyword, name the Bundle with `bundle_id=`, and read `domain.action.type` on the result to see the action now in place. The method that does this is `domains.update` in the beta Claude Tag API, which only Claude Enterprise organizations can use.

```python
client = anthropic.Anthropic()

domain = client.beta.organization.claude_tag.bundles.domains.update(
    "apr_01Tk7mWb4XcQ9dF2yLs8Vn3e",
    bundle_id="capp_011CZkZjLP1cWxj5EtMmdgbq",
    match={"ports": None, "methods": None, "path_patterns": None},
    action={"type": "block"},
)

print(domain.action.type)
```